**Identity and access** on admin.claude.com contains the API keys page (https://admin.claude.com/api-keys), used under Centralized Management to create and delete keys that work across all organizations below a parent organization. The scopes on the key determine the role required. Compliance API scopes call for a parent organization owner. A key limited to group scopes can be handled by a parent organization owner or a parent organization admin. The parent must be enrolled and include a Claude Enterprise organization.